Rosa manages a small veterinary clinic, and a colleague has suggested an add-on for Claude that helps a team keep track of what it knows. Before agreeing, she wants to see exactly what comes in the package.

The add-on is the KoalaFix plugin, listed in the Claude marketplace at claude.com/marketplace/plugins/koalafix. Its "What's included" list names two skills, `koalafix` and `start`. The `koalafix` skill is the team's shared memory in KoalaFix: facts, decisions, conventions and who is working on what. The `start` skill connects KoalaFix and shows what it does, which the listing says takes about a minute.

Rosa now has her answer: one skill handles getting connected, and the other holds the knowledge that her team shares.